The alert job at a parking-garage app company asks, every fifteen minutes, for security changes that happened in the previous fifteen minutes. One change happened at 9:02 but landed in the company's logs at 9:40, so no run ever examined it.

Activities from the Compliance API Activity Feed on Claude Platform can arrive late, and a window built on `created_at` misses them in this way. Unless the rule says otherwise, a Security posture detection rule in a SIEM (security information and event management system) should cover the time since its last completed run, measured by `stored_at`, the moment the company stored the activity. The 9:40 arrival then falls inside the next run's range.

Anthropic's sample queries omit this range, so the developer adds it to each one, including this rule for attestations that ended automatically:

```sql
type == "org_security_control_attestation_updated"
AND action == "lapsed"
```